# Code review: paging through project tag values in Python

The function under review calls List Project Tag Values in the Claude Admin API (beta, for eligible Claude Enterprise organizations) over plain HTTP with the Python `requests` library. It is meant to collect every value on a tag key's list, archived ones included.

```python
import requests

def all_values(key_id, api_key):
    url = f"https://api.anthropic.com/v1/organizations/apps/project_tag_keys/{key_id}/values"
    headers = {
        "anthropic-version": "2026-10-21",
        "anthropic-beta": "ce-project-tags-2026-10-09",
        "Authorization": f"Bearer {api_key}",
    }
    params = {"include_archived": "true", "limit": 500}
    values = []
    while True:
        body = requests.get(url, headers=headers, params=params).json()
        values += body["data"]
        if len(body["data"]) < 20:
            return values
        params = {"page": body["next_page"]}
```

**The page size is out of range.** `limit` accepts `1` to `100` and falls back to `20` when omitted. Use `100` for the fewest round trips.

**The follow-up request loses its filter.** Replacing `params` discards `include_archived`, which then reverts to its default of `false`. A cursor passed as `page` must travel with the same `include_archived` and `prefix` as the request it came from, or the API answers `400`.

**The stop condition is a guess.** The response says when the list ends: `next_page` is `null` when there are no more results, and an opaque cursor otherwise. Test that field and pass the cursor back unchanged.

The corrected loop:

```python
    params = {"include_archived": "true", "limit": 100}
    values = []
    while True:
        response = requests.get(url, headers=headers, params=params)
        response.raise_for_status()
        body = response.json()
        values += body["data"]
        if body["next_page"] is None:
            return values
        params["page"] = body["next_page"]
```

No extra sort is needed for case-insensitive order, since the `BetaProjectTagValue` objects in `data` arrive ordered by their lower-case form.